`auth_time` is the claim that tells an app when a person last signed in to Claude, in the beta feature signing in with Claude. It matters because two authorization parameters, `prompt=login` and `max_age`, do not cause the person to sign in to Claude again. An app that cares about the time of the last sign-in reads this claim instead of relying on either parameter.